**Our Blazor WebAssembly form needs a searchable drop-down that loads its items asynchronously. I believe the DevExpress plugin for Claude has a skill covering that. True?**

True. The DevExpress Blazor Components plugin in the Claude marketplace contains `devexpress-blazor-combobox`, a skill that builds and configures the DevExpress Blazor ComboBox (`DxComboBox`). That component is a drop-down/select editor for Blazor Server, WebAssembly and Hybrid apps, so your hosting model is included. The skill's listed uses take in data binding, whether sync or async, as well as searching and filtering.